**Every request we send is tagged with a tenant string in `metadata.user_id`, so enforcement is already per tenant. True?**

I set this up a while back and considered isolation handled.

**Answer:** Not true. On a platform without user profiles, `metadata.user_id` is the most that distinguishes one end customer's Claude API requests from another's, and it is only free text. All those requests still arrive under your organization. If Anthropic's automated safety classifiers lead to an enforcement action because of one tenant, that action can apply to your whole organization.

User profiles are the Claude Platform feature for this. You create one profile per end customer and send its Anthropic-assigned ID on that customer's requests. A safety restriction or ban can then apply to that profile instead of the organization.